**Q: One switch to stop Claude Code saving both my transcripts and my typed prompts?**

Set the `CLAUDE_CODE_SKIP_PROMPT_HISTORY` environment variable. Despite its name, it covers more than prompt history: Claude Code skips writing the session transcript as well as the history of prompts you typed. It applies to three kinds of session: interactive sessions, sessions run with `claude -p`, and Agent SDK sessions.

This matters because Claude Code stores transcripts and history unencrypted, protected only by OS file permissions. The variable does not make a session leave nothing on disk, though. Some session files are still saved, such as debug logs while debug logging is on.